**Choosing a Claude interactive connector by the result you need**

Anthropic's interactive connectors, announced on January 26, 2026, open work tools inside a Claude chat using MCP Apps, an extension to the Model Context Protocol. This guide matches five of them to the output a user wants, based on how Anthropic described each one.

**A diagram.** Choose Figma. A prompt turns text and images into flow charts, Gantt charts or other visual diagrams, and these are made in FigJam.

**A slide deck.** Canva fits this need. It supports creating a presentation outline first and then customizing branding and design in real time, with client-ready decks as the result.

**An analytics chart to investigate.** Amplitude is the match. After building a chart, the user can explore trends and change parameters interactively to uncover hidden insights.

**An updated board or a view of progress.** Pick monday.com. It covers managing work, running projects, updating boards, smartly assigning tasks and visualizing progress with insights.

**Company research and outreach.** Clay handles this. It lets the user research companies, find contacts with email and phone info, and pull data like company size and funding. Personalized outreach can then be drafted directly in the conversation.

Several of these produce something visual, so the subject decides the choice. A flow chart or Gantt chart points to Figma, a presentation to Canva, analytics trends to Amplitude, and the progress of project work to monday.com.